**Q: Are there sample MCP Apps I can play with? What do they show?**

The MCP Apps repository, `modelcontextprotocol/ext-apps` on GitHub, publishes example servers that render interactive UI in Claude. You run them locally with `npx` and connect them to Claude Desktop through its configuration file. Four examples are:

- **Customer Segmentation:** data visualization with scatter charts and clustering analysis
- **Map:** an interactive 3D globe viewer built on CesiumJS
- **ShaderToy:** real-time GLSL shader compilation and display
- **Sheet Music:** ABC notation rendering with interactive audio playback

The repository's `examples` folder has more, each with a ready-to-use config snippet. Because Claude Desktop runs them locally, they can't be used to test app tools, entry points, or embedded websites, which need a remote server.